One download per version, one stored ID per version, one permitted purpose: these rules govern a confidential resource in Enterprise Frontier Safeguards (EFS) onboarding. The purpose is checking customer eligibility, and only colleagues inside the platform's organization who need it for that task may see it, as the Agreement with Anthropic makes it confidential. Fetching it takes the same requests as for zero data retention (ZDR), after the platform's approval and its acceptance of the EFS terms. The resource is Anthropic's eligibility list.